**Decision guide: matching a task to a skill in the Xsolla AI Toolkit**

The Xsolla AI Toolkit, a plugin in the Claude marketplace, divides its work among named skills. The questions below lead to four of them, each described according to the plugin's listing.

**Is an Xsolla account or a set of credentials missing?**
Choose merchant-setup. It walks through opening a new Xsolla merchant account and obtaining API credentials, and it is meant for a user who needs to create an Xsolla Publisher Account or get API keys.

**Does the task concern what a game sells, or at what price?**
Choose catalog-design. This skill configures the game's Xsolla catalog and wires up the full sell-side flow. Virtual items, virtual currency and its packages, bundles, game key packages, item groups and regional pricing all fall within it.

**Should the sign-in screens carry a brand?**
Choose login-styling. It puts a custom visual style, theme or brand on the Xsolla Login widget, identified as Login Widget 2.0 (`@xsolla/login-sdk`). The screens it affects are sign-in, sign-up and password reset, and its primary path is API-based.

**Does a server need to hear from Xsolla about payments or refunds?**
Choose webhooks-impl. Xsolla webhooks are server-to-server notifications, and this skill both implements and validates the backend that receives them for a headless web shop. The notifications it covers include `user_validation`, `payment` / `order_paid` and `refund` / `order_canceled`.

A request for a currency package thus points to catalog-design, while a request to handle `order_canceled` points to webhooks-impl.